**Q: I'm writing the IAM policy for our Claude apps gateway. It already has `bedrock:InvokeModel`, so I assume that covers the guardrail we're adding to the Bedrock upstream?**

It doesn't. Once a Bedrock upstream in `gateway.yaml` has a `guardrail` block (supported in Claude Code v2.1.281 or later on the gateway server), you also grant `bedrock:ApplyGuardrail` on that guardrail.

The permission goes to whichever principal signs that upstream's requests. Ordinarily that is the gateway's own AWS principal, such as the IAM role that `auth: {}` picks up on EKS, ECS, or EC2. If the upstream uses `assume_role`, the signer is the role named in `role_arn`, and that role is the one that needs `bedrock:ApplyGuardrail`.